**Decision guide: page, ping or log under oncall-kit's example policy**

The fictional `ONCALL.md` in `examples/run1-webshop` of Anthropic's anthropics/oncall-kit repository sorts findings for a made-up web shop into three severity norms. The numbers below belong to that example only.

**1. Does a paging row fire?** Each row gives a threshold, a sustain time and an exemption.

| Signal | Page when | Sustain | Exempt when |
|---|---|---|---|
| checkout error rate | > 2% | > 5 min | inside a posted deploy window (log and watch; page anyway at > 5% or > 15 min) |
| card decline rate | > 2× same-hour 7-day baseline | > 10 min | processor status feed already declares an incident (post to the existing thread instead) |
| webhook relay queue age | > 120 s | > 10 min | nightly import window 02:00–03:00 UTC |
| checkout p95 latency | > 1.8 s | > 10 min | none |

A row that fires means checkout is down or degraded for real users now, which warrants a page at any hour.

**2. Is a deploy window open?** The release bot posts start and finish messages per service in #releases, the `deploys` binding. The window runs from a start to its finish, or for 30 min after a start that has no finish. A missing finish is assumed to be a stuck deploy, which is its own incident.

**3. Is it worth a daytime look?** A single-processor oddity with healthy failover, or a trend that is elevated but under threshold, gets a business-hours ping.

**4. Anything else** becomes a morning log line. Findings below the page tier are appended to `lessons.md`.

**When unsure,** CLAUDE.md rule 3 applies: lean toward paging on the page tier, and toward the log on the log tier.